A front-end engineer wants to mock up a new filter panel for her company's booking site. The mockup has to look like the screens that already exist, and she doesn't want to describe each button and card in words.

Claude Design, Anthropic's beta product for visual work with Claude, can start from the real thing. In his July 24, 2026 article, Anthropic product designer Nate Parrott says that when designing a feature for an existing app or website, you can connect GitHub or work from your local codebase in Claude Code, Anthropic's coding tool. Claude then fetches your components and existing screens and uses them as a starting point. Parrott reports that it can recreate existing designs with "pretty high fidelity," and he attaches a condition: it takes a few tries. The engineer should expect to iterate before the match is close.